**The Claude Code Day Zero Questionnaire™**

The Claude Code Day Zero Questionnaire™ is a feature of "Day zero: founder stories," Anthropic's series of profiles of startup builders. It puts the same "silly questions" to founders in order to learn more about the person behind the keyboard. Kostiantyn Vlasenko, who created the iOS stress management app Respiro, answered it in his profile dated May 1, 2026. The questions he received covered who or what inspires him, what he would have done differently, a title for a book about his startup journey, his workspace and his open browser tabs.